An Edit can fail with `File has not been read yet` in an application built on the TypeScript Agent SDK when the application has dropped the earlier `Read` result for that file from the conversation context. If Claude will edit the file next, the application can tell Claude Code that the file counts as read, giving its path and the modification time from the earlier read. The `Query` method that records this is `seedReadState(path, mtime)`, available from TypeScript SDK v0.2.83.